Creative pitches, marketing presentations, lifestyle brands, event promotions and inspirational content are the five uses that Anthropic's theme-factory skill lists as the best fit for its theme inspired by golden hour sunsets. Someone preparing an event promotion with the skill, which is published in the anthropics/skills repository on GitHub, would find that use listed under the Sunset Boulevard theme.